JavaScript marks a current boundary for the web fetch tool on Claude Platform: websites rendered dynamically with it are not supported. Pages that need a real browser, whether for rendering, clicking or filling forms, are a case for the browser use tool. The two tools run in different places. Web fetch is a server tool that the API executes, whereas browser use is a client tool in which the application drives the browser and returns page text or screenshots to Claude as tool results.